**Why Claude replied to a channel message with no mention**

Someone posts a top-level message in a Slack channel without typing `@Claude`, and Claude answers it in a thread anyway. By default this is allowed, because channels start on **Respond automatically**. Claude also answers any kinds of untagged messages that a person in that channel has told it to handle. The Claude Tag control behind replies without a mention is the channel's **How Claude participates** setting, and switching it to **Only when @-mentioned** turns them off.